A site reliability engineer maintains a nightly job that lists the connectors members have asked for in claude.ai. Its error handler logs every failed call as "bad request" with only the status number, which leaves the on-call person unable to tell one 400 from another.

The job calls List Connector Requests (`GET /v1/organizations/connector_requests`), part of the Connectors API, which is in beta, is available to Claude Enterprise organizations only, and requires `anthropic-beta: ce-connectors-2026-09-16`. Besides the general HTTP errors that any method can return, this endpoint has its own error code, `too_many_connector_requests`, sent with HTTP status 400. The code is the value of `error.details.error_code` in the response body.

The handler should parse the body and log or branch on `error.details.error_code`. That distinguishes `too_many_connector_requests` from other 400 responses, such as the one for an `organization_id` that is neither a UUID nor an `org_`-prefixed ID.